Felix inherited a dozen Model Context Protocol (MCP) tools for a print shop, and each description tells the user to encode artwork as base64 and paste it in. He would like to move to a cleaner approach eventually and hopes that someone will write down the steps for converting servers like his.

The MCP File Uploads Working Group has that writing in scope. Its documentation work includes two pieces: specification sections covering file input declaration, and a migration guide for MCP servers that currently use ad-hoc base64 instructions. The migration guide is aimed at precisely Felix's situation, while the specification sections will describe how a file input is declared. Both are in-scope work for the group, and the underlying proposal, SEP-2356, is listed as Draft, so Felix should follow its progress before rewriting the tools.